The review-reputation skill in Anthropic's Small Business plugin marks two connectors as optional. A support desk (Zoho Desk) supplies tickets by customer, priority and status, with complaints in the customer's own words. Gmail supplies complaint and praise language found in threads. Two other inputs are always available: web research on publicly visible reviews on Google, Yelp and Facebook, and reviews that the owner pastes or exports. The skill calls pasted or exported reviews "the best source there is," since they come with dates and ratings.